**Q: Quick check: for a Zoom Video SDK Linux bot, the session password in the config file is optional, correct? And where does the token come from?**

Correct, the password is optional. In the Zoom plugin's `video-sdk/linux` skill, from Anthropic's knowledge-work-plugins repository, session credentials go in a `config.json` placed in the `bin/` directory. The file has three fields: `session_name`, `token` and `session_psw`, the optional password. The token is a JWT, which you generate with Zoom Video SDK credentials from marketplace.zoom.us.

```json
{
    "session_name": "your-session-name",
    "token": "your.jwt.token",
    "session_psw": "optional-password"
}
```